A site reliability engineer at a game studio needs to adjust which internal addresses Claude's requests may be forwarded to and set how much gets logged. She wonders whether that means editing a config file inside a running container.

Her Kubernetes cluster runs MCP Tunnels (private beta), whose MCP Gateway is the Anthropic-provided component that routes Claude's requests to MCP servers in a private network. In the Helm chart, fields under `gateway.config.*` are passed through to the gateway's config file, so she edits her values file instead. The common adjustments are `upstream.allowed_ips`, `log_level`, and `upstream.tls` for routes that use `https://`.

```yaml
gateway:
  config:
    log_level: info
    upstream:
      allowed_ips:
        - 10.0.0.0/8
```

She applies the change with `helm upgrade`, specifying `--version` and her values file. A config change like this needs no API token.